**Q: During cleanup yesterday's on-call revoked the sessions on an AWS role, and I just did the same on the role Claude Tag uses for federated access. Now everything Claude sends gets 403. Do I need to remove the connection and set it up again?**

The 403s are expected, and Claude recovers by signing in again on its own. Once you revoke the sessions of an AWS role connected through Claude Tag's federated agent access, AWS denies Claude's requests until Claude signs in to the role again. Claude does that within about five minutes if AWS keeps answering requests with 403.

If the 403s continue after that, check whether a bucket policy, permissions boundary, or service control policy denies the action.